# Lab exercise: complete the Rust program that calls Claude

**Setup.** This exercise uses the Claude API's Rust SDK, which is a beta release. Two dependencies are needed: the `anthropic` crate from crates.io, and Tokio, the async runtime, with two features enabled.

```bash
cargo add anthropic
cargo add tokio --features macros,rt-multi-thread
```

**Task.** Write a program that asks Claude Opus 5.6 for a haiku, allows 1024 tokens and prints the reply. Before reading the solution, decide how the client is created, how the parameters are assembled and which call is awaited.

**Solution.**

```rust
use anthropic::{
    Client,
    types::messages::{MessageCreateParams, MessageParam, Model},
};

#[tokio::main]
async fn main() -> anthropic::Result<()> {
    let client = Client::from_env()?;
    let params = MessageCreateParams::builder()
        .model(Model::ClaudeOpus5_6)
        .max_tokens(1024)
        .messages([MessageParam::user("Write a haiku about rain")])
        .build();
    let message = client.messages().create(params).await?;
    println!("{}", message.text());
    Ok(())
}
```

**Marking guide.**

- `Client` is imported from the crate root, and the three message types come from `types::messages`.
- `main` is async, carries `#[tokio::main]` and returns `anthropic::Result<()>`.
- The client comes from `Client::from_env()?`.
- The builder chain ends in `.build()`, and `create(params)` is followed by `.await?`.
- The output is read with `message.text()`.

**Follow-up question.** The program will run on your laptop today and in CI next week. Which Claude Platform credential fits each place?

**Answer.** Sign in with Anthropic's CLI on your own machine. Use Workload Identity Federation in CI, and likewise on a server with an identity provider. Reserve a Developer API key for cases that neither method covers, such as a tool that needs a key.